The OS keychain, and never the disk, is where Claude Code keeps the secret of a user's Asana OAuth app, as the Asana plugin README describes it. Claude Code asks for the secret at a prompt and then stores it securely there. This behaviour is triggered when `claude mcp add` is run with the `--client-secret` flag and nothing written after it as a value, as in the fragment `--client-id YOUR_CLIENT_ID --client-secret`.